**Nobody deployed anything, yet our production agent on the Claude API behaves differently since a teammate uploaded a tweak to our custom Agent Skill. How is that possible?**

Look at the `version` field of the Skill entry in your request's `container` parameter. When it says `"latest"`, or when it's missing altogether, each request resolves to the Skill's newest version. An upload by anyone in the workspace therefore takes effect on your production agents immediately, with no deploy on your side.

The production practice is to pin every Skill to a specific version, such as the custom version ID `skver_01AbCdEfGhIjKlMnOpQrStUv`. With a pin in place, later Skill updates never alter deployed behavior, and the agent moves to a new version only when you change that value.